# Decision guide: which action changes a Claude Enterprise member's limit the way you intend?

Several actions in the Claude Enterprise Admin API (public beta, for Enterprise plans with usage credits enabled) look alike but leave a member in different states. A per-user override is a spend limit written for one member; without one, the member inherits a seat-tier, group or organization default. Every API call below needs the `write:spend_limits` scope.

| Goal | Action |
|---|---|
| Give one member a specific cap | `POST /v1/organizations/spend_limits` with `amount` as a non-negative integer decimal string in minor units |
| Stop one member from using usage credits | The same POST with `"amount": "0"` |
| Let one member spend with no cap | The same POST with `"amount": null` |
| Return one member to the inherited limit | `DELETE /v1/organizations/spend_limits/{spend_limit_id}` |
| Grant a member's pending request for more | `POST /v1/organizations/spend_limit_increase_requests/{id}/approve` |
| Change a seat-tier, group or organization default | claude.ai settings |

**`null` or DELETE?** Posting `null` makes the member unlimited. Deleting the override makes the member fall back to the inherited limit, and the response confirms it:

```json
{ "type": "spend_limit_deleted", "id": "spl_01RsTuVwXyZaBcDeFgHiJk" }
```

**POST or approve?** When the member has a pending increase request, a direct POST changes the limit but does not transition that request. The approve endpoint is the one that resolves it.

**API or settings?** These two spend limit endpoints write and delete per-user rows only. A POST whose `scope.type` is anything other than `"user"` fails with 400 "scope.type: not yet supported". A DELETE aimed at a seat-tier, group or organization row fails with 400 "Only per-user spend limits can be deleted via this endpoint."